**One sign-in for tasks, chats, and Code sessions**

A plugin's remote MCP server that requires OAuth normally takes two sign-ins in Claude Desktop on 3P (third-party): one for **Code** and one for the rest of the app. A single sign-in can cover tasks, chats, and Code sessions instead. Users go to **Plugins**, click **Add** beside the administrator's entry under **From your organization**, and authenticate. This flow applies after the administrator replaces the plugin server with a `managedMcpServers` entry that uses `oauth`.